Dragging points around an interactive scatter often raises a question, such as why moving a point sideways changes its influence on the fit far more than moving it up. In the same Claude.ai conversation, the user can describe the observation and ask Claude for the math behind it, in this case the leverage formula and where horizontal distance appears in it. Claude then adds a second visual underneath that shows the formula at work.